Shortlisting recent startups for investment research is one of the tasks that a Claude user can handle through a marketplace plugin. Two related tasks sit beside it: looking back through past leaderboards, and comparing tools by their community ratings and reviews. All three appear in the Claude marketplace listing for the Product Hunt plugin, which presents them as ways to discover and research software.